"Optional changes" in the CLAUDE.md of the "Ship Your First Managed Agent" workshop lists one editable file or folder per part. After a part passes, the participant may ask for a change and Claude Code makes it:

- Part 1, `prompts/commander.md`: what the commander is told
- Part 2, `prompts/investigator.md`: how an investigator is briefed and what it hands back
- Part 3, `memory-seed/*.md`: what the team already knows
- Part 4, `skills/postmortem-report/SKILL.md`: what the postmortem must contain and how it should look